Printing the whole reply object fills the screen of a Ruby greeting-card generator with structure, when its developer expected a plain string from Claude.

In the Anthropic Ruby SDK, the response of `anthropic.messages.create` holds its output as blocks in `message.content`. Each block has a type, so check `block.type == :text` (a symbol) before reading `block.text`:

```ruby
anthropic = Anthropic::Client.new
message = anthropic.messages.create(
  max_tokens: 1024,
  messages: [{role: "user", content: "Hello, Claude"}],
  model: :"claude-opus-5-6"
)

message.content.each do |block|
  puts block.text if block.type == :text
end
```

Swapping the greeting for a card prompt leaves the loop unchanged. The `model` argument can be written as the symbol `:"claude-opus-5-6"` or as the constant `Anthropic::Model::CLAUDE_OPUS_5_6`.